A regional magazine names an advisory practice to its annual list, and the office manager wants the badge in every email signature. The SEC compliance checklist in Anthropic's Claude for Financial Advisors plugin (rules as of July 2026) treats an outside award like this as a third-party rating under its Marketing Rule checks. The adviser must disclose the date and period of the rating, the identity of the rating provider, and whether compensation was paid in connection with obtaining or using it. The adviser also needs a reasonable basis to believe the survey methodology was fair, which means structured so that favorable and unfavorable responses were equally easy to give. The checklist offers template wording to adapt to the firm's approved language: "[Rating] awarded [date] for [period] by [provider]. [Compensation [was/was not] paid to receive or promote the rating.]"